Reading usage and estimated cost across a Claude for Government tenant's organizations starts with a configuration change, made ahead of creating any key. In the tenant admin portal, the tenant administrator opens **Settings > Config** and looks under **Admin Console**. The entry to expand there is **Tenant usage keys** (the feature is in beta); its switch goes on, followed by a click on **Save changes**. If no such entry appears in the portal, the tenant's Anthropic representative is the person to contact.